During a live demo, a slide-generation product finds that a client's Claude organization can't be charged. The founder would rather absorb the cost than show an error.

Linked billing on Claude Platform OAuth (in beta) allows that. The product sends the request again with `bill_to: "self"` in `billing_policy`, which makes it a request that the product's own organization pays for. Requests that send `billing_policy` need the beta header `user-profiles-billing-2026-10-01` on the Claude API.

The credential matters. The resent request must authenticate as the app's operator service account, which is set in the Claude Console, and not with a customer's access token. One group has no such fallback: an organization that Anthropic has limited to billing customers can't pay for requests itself.